**Quoting a monthly cost to a car-wash chain**

A contractor is bidding on a tool that replies to online reviews for a car-wash chain. She expects 20 million input tokens and 4 million output tokens a month, and the client wants to see alternatives to Claude Sonnet 5.

Base prices are given per million tokens (MTok), input then output:

| Model | Price / MTok | Monthly estimate |
| :-- | :-- | :-- |
| Claude Sonnet 5 | $2 / $10 | $80 |
| Claude Sonnet 5.6 | $2 / $10 | $80 |
| Claude Opus 5.6 | $4 / $20 | $160 |
| Claude Fable 5.2 | $8 / $40 | $320 |
| Claude Haiku 5.5 | From $0.10 / $0.50 | From $4 |

The Haiku 5.5 figure is a starting price. Since the legacy Claude Sonnet 5 and the current Claude Sonnet 5.6 share a base price, she can propose the newer one at the same rates. Batch discounts and prompt caching are not included here.